**Q: We want both ZDR and our own encryption key in a single Claude Platform workspace. Does any setup allow that, and what would the key even encrypt?**

Enterprise Frontier Safeguards (EFS), currently in beta, allows it. EFS is zero data retention (ZDR), yet Claude Platform lets you attach a customer-managed encryption key (CMEK) to a workspace that uses it. The key has a job there because an EFS workspace's Sealed Safety Data is written to storage that you own. Anthropic encrypts that Sealed Safety Data under your key before writing it to your bucket. Legacy zero data retention (Legacy ZDR) gives you no such combination, since it can't share a Claude Platform workspace with CMEK.